**Q: How do I trim the margins off a PDF page with pypdf, and what units are the numbers in?**

Set the four edges of the page's `mediabox`: `page.mediabox.left`, `page.mediabox.bottom`, `page.mediabox.right` and `page.mediabox.top`. All four values are measured in points. After changing them, add the page to a `PdfWriter` with `add_page` and write the result to a new file. The pdf skill's advanced reference in Anthropic's anthropics/skills repository demonstrates this on the first page of `input.pdf`, using 50 for the left and bottom edges, 550 for the right and 750 for the top, and saves the page as `cropped.pdf`:

```python
from pypdf import PdfWriter, PdfReader

reader = PdfReader("input.pdf")
writer = PdfWriter()

page = reader.pages[0]
page.mediabox.left = 50
page.mediabox.bottom = 50
page.mediabox.right = 550
page.mediabox.top = 750

writer.add_page(page)
with open("cropped.pdf", "wb") as output:
    writer.write(output)
```